**Taylor McCaslin (GitLab)**

Taylor McCaslin is identified in Anthropic's GitLab case study as product lead for AI and ML tech at GitLab. McCaslin focused on putting Claude's capabilities in the hands of team members across departments, from engineering to marketing. On using Claude both inside the company and in its products, McCaslin said: "By using the same Claude models internally that we offer externally, we're better able to build AI solutions that we trust and use ourselves."